**Reading the rest of a long tool output**

A file that Claude Code read through a tool may be far longer than the 10,000 bytes that the Compliance API returns by default for each tool block in a local session transcript (Claude Enterprise only). The largest amount obtainable is the server maximum of roughly 1 MiB per string, requested with `-1`; asking for a bigger number yields that same maximum. Zero is not a way to switch the cap off, since `0` is rejected with 400 Bad Request. For results, the parameter to set is `tool_result_max_bytes`, and its counterpart for call inputs is `tool_use_input_max_bytes`.